A training coordinator wants her internal portal to display a Zoom meeting's invitation, hand out invite links, and edit the questions people answer when signing up. The programmer assigned to the portal needs the matching permissions. According to the granular OAuth scopes reference in the Zoom plugin, a partner-built Claude plugin in Anthropic's knowledge-work-plugins repository, getting a meeting invitation takes `meeting:read:invitation`, creating a meeting's invite links takes `meeting:write:invite_links`, and updating registration questions takes `meeting:update:registration_question`. Those three come with both `:admin` and `:master` variants. Listing registration questions takes `meeting:read:list_registration_questions`, and its only suffixed form is `meeting:read:list_registration_questions:admin`. The spelling differs between the pair: the update scope ends in singular `registration_question`, while the list scope ends in plural `registration_questions`.